A high school coach keeps a season of match recordings on his home computer and wants them sharper and steadier before showing them to the team. Before he asks an AI agent to help, he has two practical questions: where does the processing happen, and is his machine the right kind?

The Claude marketplace listing for the AI Video Enhancer Studio plugin answers both. It says the plugin "Runs locally on your files," which means the work is done on the coach's own computer, using the recordings already stored there. The listing also names the hardware: a Windows PC with an NVIDIA RTX GPU, the graphics card on which the upscaling, stabilizing, denoising and frame-rate conversion are performed. His first step is therefore to confirm that the computer runs Windows and that its graphics card is an NVIDIA RTX model.